`mcp-proxy`, the proxy in the stack of a Claude Enterprise MCP tunnel, has a log to read on every cluster or host where the tunnel runs. Verification with several of them covers all of those logs. A member asks Claude to use one of the connector's tools and repeats the request until a new `request completed` line has appeared in each log. There is one exception: when the procedure you follow names the install to test, you test that install.